A workspace that is already handling requests may not be covered by your own encryption key right away. On Claude Platform, the wait for the key to take effect on such a workspace can last up to a day. When planning a launch, attach the key first and send traffic afterward. The key in question, held in AWS KMS, Google Cloud KMS or Azure Key Vault, is the customer-managed key (CMEK).